**Where a channel's `slch_` identifier appears**

An identifier that begins with `slch_` refers to a channel in the Anthropic Terraform provider's Claude Tag workspace listing, the data source `anthropic_beta_claude_tag_slack_workspaces` (the provider is in public beta). The records that state the origin of the `enabled` and `environment_id` settings identify a channel with such a value. It is the read-only String `slack_channel_id`, nested in the `slack_channel` attribute of `items.sources.enabled` and of `items.sources.environment_id`.

```
items.sources.environment_id.slack_channel.slack_channel_id   (String, starts with slch_)
```